The full layout of the Claude Customer Support Agent quickstart, meaning the app with both sidebars, is the default one. A developer reaches it under either of two names for each task. Running the app is done with `npm run dev:full` or the identical `npm run dev`. Building it is done with `npm run build:full` or the identical `npm run build`.

```bash
npm run dev:full
npm run build:full
```